**Q: When Claude tests a web app with Computer Use, how does it know what happened after a click?**

It sees the result. When Computer Use tests a web application, each tool call returns a screenshot. That applies to a call whose action is `screenshot`, and equally to calls with actions such as `left_click` and `type`. After clicking or entering text, Claude therefore has immediate visual feedback about the current state of the interface.

The repeated screenshots form a constant feedback loop. Claude takes an action, looks at the image that comes back, works out what is happening on screen, and adjusts its next action to match.